**Does `--bare` ignore my Claude Code settings files completely? I'm worried about my permission rules.**

It doesn't ignore them. Bare mode, the faster-starting mode that skips auto-discovery of most configuration, continues to read settings files along with the permission rules inside them.

What it leaves out are hooks and auto-discovered MCP servers. Suppose your `~/.claude/settings.json` contains both permission rules and a hook: Claude Code reads the rules, but the hook never fires. Likewise, an MCP server declared in the project's `.mcp.json` won't run.

If a bare run needs an MCP server, supply it on the command line with `--mcp-config <file-or-json>`. Passing hooks through `--settings` is not a workaround, because they still don't run, so skip bare mode when a hook is required.